**I need the Claude button to line up with our other sign-in options. How tall is it, and how rounded?**

At the default font size of 14 pixels, on a page whose root font size is 16 pixels, the Claude button is 40 pixels tall with an 8-pixel corner radius. Its padding is 8 pixels above and below and 12 pixels at each side. The sign-in and Linked billing buttons of Claude Platform OAuth (a beta) share these measurements, which come from three declarations on `.claude-button`:

```css
min-height: calc(40em / 14);
padding: calc(8em / 14) calc(12em / 14);
border-radius: calc(8em / 14);
```

All three scale with the button's font size. To match a taller row of buttons, change the `font-size` line rather than these values.